**Q: I'm reading agents into Terraform with Anthropic's provider. Where can I see which agents a coordinator is allowed to spawn?**

Look at `items.multiagent.coordinator.agents` in the `anthropic_beta_agents` data source. The `items` attribute holds the agents that the data source returns, and each one has a `multiagent` attribute for its multiagent orchestration configuration, which is null when the agent is single-threaded. Inside it, `coordinator` has exactly one attribute, the read-only `agents`, whose type is Attributes List. That list names the agents the coordinator may spawn as session threads, and each of them is resolved to a specific version. The Anthropic Terraform provider is in public beta, so there may be breaking changes that require updates to your configuration.